A Compliance Access Key with the `read:compliance_user_data` scope gives access to session data through Anthropic's Compliance API. With it, an integration can list the sessions that an organization's users run in Claude apps and agents, such as Cowork and Claude Code, and retrieve their transcripts. Primary owners and organization owners create this type of key in claude.ai.